ABI filtering restricts an Android build to only the CPU architectures the app needs. The Zoom plugin's SDK Size Optimization guide (in Anthropic's `knowledge-work-plugins` repository) calls it the primary method Zoom recommends for reducing the APK size of an app that uses the Zoom SDK. The setting goes in the app module's `build.gradle`, inside the `ndk` block of `defaultConfig`. One option targets modern devices only, and the other adds `armeabi-v7a` for broader device support.

```gradle
// build.gradle (app module)
android {
    defaultConfig {
        ndk {
            // Option 1: Modern devices only (smallest size)
            abiFilters 'arm64-v8a'
            
            // Option 2: Broader device support
            // abiFilters 'arm64-v8a', 'armeabi-v7a'
        }
    }
}
```